For a steering committee, a legal operations director needs a checklist of actions and progress signs for each stage of an AI rollout. A summary table in Anthropic's guide "Claude for the legal industry" supplies them. Foundation actions are a security and privilege review, identifying 2–3 champion teams, installing pre-built plugins and connecting 1–2 core systems; expect the first "this saved me an hour" moments. Pilot actions include demoing wins to adjacent practice groups, with measurable time savings and pull from other teams as expected signs. Scale actions include encoding pilot learnings as firm-wide skills and onboarding the next wave of users. At that stage, skills are shared across practice areas and support tickets asking "how do I do this" decline.